# How to place a synced directory group in Claude for Government

These steps are for a tenant administrator whose identity provider already pushes groups to Claude for Government over SCIM. A provisioning rule matches a synced directory group and places its people in an organization.

1. On the Identity and access page, go to **Provisioning rules (SCIM)** and read **Synced, not routed**. These are directory entries with no linked account yet. New people among them get in once a provisioning rule places them or a sign-in rule covers them. Anyone who already holds an account can still sign in meanwhile.
2. Check whether any group member already has an account in a different organization. The new rule can move that person, unless they are a Primary Owner.
3. Pick the group from the synced list, choose the target organization, and click **Add rule**. The rule lands at the bottom of the list and the first match wins, so reorder it if it needs higher priority.
4. Enter a member's address in Preview routing. With SCIM connected, the result shows the ordered rules and each rule's outcome for directory provisioning as well as for sign-in.
5. Return to **Synced, not routed**. Entries for people who have been placed are cleaned up automatically, both here and under **Rejected sign-ins**.

## When someone is still not placed

- **No organization:** a provisioning rule does not place an account that belongs to no organization, which is how the tenant's first administrator starts.
- **Unverified domain:** people whose email domain the tenant hasn't verified are not placed.
- **No seat:** people whose mapped seat tier has no free seats wait until one is available.